# Briefing: Pacing Rules in the legal-builder-hub Cold-Start Interview

**Subject.** The cold-start-interview skill of the `legal-builder-hub` plugin (anthropics/claude-for-legal) gives Claude rules for how to ask its questions. The interview builds a practice profile used to recommend a starter pack of community legal skills.

**Look for existing documents first.** Much of what an interview might ask is probably already written down: a company description, playbook, escalation matrix, style guide, handbook, jurisdiction list or matter portfolio. The skill tells Claude to request a link or a paste before asking anyone to type such material from memory. Its default wording for anything longer than a sentence is "Paste a link or a doc, or give me the short version".

**Keep each turn small.** A turn may hold no more than 2-3 answerable prompts, and subparts count. One question with 5 subparts is treated as 5 questions. The skill's test is whether the user can answer without scrolling, and it prefers structured tap-through questions where possible because they need neither scrolling nor typing.

**Wait when typing is required.** Practice area and industry are tap-through questions, but asking what the user does most calls for a real answer. For such a question Claude is to say "This one needs a typed answer — I'll wait." and hold off on the next question until the user responds.

**Account for every skip.** Claude is told to keep track of anything the user passes over. Ahead of writing the profile and recommending a starter pack, it lists those items and asks whether the user wants to complete them now or leave placeholders. The skill forbids writing a profile with silent gaps. Each placeholder should reflect a deliberate skip the user confirmed, and `--redo` fills it in later.